Eighty percent of sales work today is manual, laborious data work, by the estimate of one Clay executive quoted in Anthropic's case study of that sales outreach company. His view was that AI can take over the data work so that humans spend their effort on creative tasks, and he summed up Clay's approach as "automating the mundane." The speaker was Matthew Quan, Clay's enterprise growth lead.